**When a gateway sits between an MCP server and its client**

A webhook endpoint that relays events to an MCP client might be tempted to forward only the `data` payload. Doing so would break recovery, because a client that resubscribes resumes from a position it has saved, and it can save only what reaches it. The MCP Events Extension (SEP-3415, created 2026-10-05) therefore obliges the endpoint to expose `cursor` along with `eventId` on its forwarding channel. An event type that cannot be replayed may come with `cursor: null`, which leaves nothing to persist for recovery.